`response` is an optional field in the reply a Claude Agent SDK app returns for `AskUserQuestion`, the tool Claude uses to ask clarifying questions. It holds a freeform reply that the user typed in place of answering the structured questions. An app should set it in just one situation: its UI allows the user to dismiss the question card and write a general message that answers none of the specific questions. In TypeScript:

```typescript
return {
  behavior: "allow",
  updatedInput: {
    questions: input.questions,
    answers: {},
    response: "Let's talk about the deadline first"
  }
};
```